**Over 70% of routine support tickets resolved by an agent**

More than 70% of routine tickets at a bootstrapped productivity tool were resolved by an AI agent serving as 24/7 first-line support. The human support staff gained time for product feedback, customer success initiatives and sensitive situations that call for a person. Anthropic reports this example in its case study of Lindy, the automation platform on which the agent was built.